Tunde is scripting the setup of a new monitoring stack for an online bookshop, and he wants the smallest request that sends Claude spans to his collector. He would also like a label that colleagues can recognize.

The request goes to `POST /v1/organizations/telemetry_destinations`, the Claude API's beta endpoint for registering an OpenTelemetry destination. Only two body parameters are required: `endpoint_url`, the collector's base URL, and `workspaces`, which says what the destination covers. Three more are optional. `display_name` is a human-readable name of 1 to 255 characters, `headers` holds request headers for each delivery, and `traces` holds the trace settings.

```json
{
  "endpoint_url": "https://gateway.example.com",
  "workspaces": {"type": "all"},
  "display_name": "Bookshop collector"
}
```

Because Tunde leaves out `traces`, every trace setting takes its default.